**Can I write a CEL condition on a Claude Tag domain entry?**

*I noticed `match.condition` in a response and assumed I could send my own expression there to get finer filtering. What's the syntax?*

You can't set it through the API. On a Claude Tag domain entry (a Bundle's allow or block rule), `match.condition` appears in responses and holds an extra condition on the request, written in Common Expression Language (CEL). When the entry has no such condition, the value is `null`. SDKs show that empty value differently: `None` in Python and Rust, `nil` in Ruby, `Optional.empty()` in Java and `""` in Go.

To narrow an entry with the Claude Tag API, which is in beta for Claude Enterprise organizations, use the fields you can send in `match`: `hosts`, `ports`, `methods` and `path_patterns`.